To pick a particular version of the web fetch tool in a beta Messages API request on Claude Platform (POST `/v1/messages`), change the tool definition's `type` and leave its `name` alone. Four type strings exist for it: `web_fetch_20260318`, `web_fetch_20260309`, `web_fetch_20260209` and `web_fetch_20250910`. The date suffix never goes into the name, and all four are paired with `name: "web_fetch"`.

```json
{"type": "web_fetch_20260318", "name": "web_fetch"}
```